Asked "What should I pack for Lands End today?" with a `get_weather` tool available, `claude-opus-5-6` in this example does three things: it thinks, calls the tool, and stops without giving packing advice yet. The thinking appears as a `thinking` block and the call as a `tool_use` block after it. The Claude Messages API reports this kind of stop with the value `tool_use` in `stop_reason`. The relevant fields of the assistant response:

```json
"content": [
  { "type": "thinking", "thinking": "", "signature": "EosnCkYICxIMMb3L" },
  {
    "type": "tool_use",
    "id": "toolu_01T1x1fJ34qAmk2tNTrN7Up6",
    "name": "get_weather",
    "input": { "city": "San Francisco" }
  }
],
"stop_reason": "tool_use"
```